**Can Opus 4.7 advise Opus 4.8, or only the reverse?**

*The advisor has to be at least as capable as the model doing the work, so I figure 4.7 advising 4.8 is rejected.*

It's accepted. In the Claude API advisor tool (beta), `claude-opus-4-7` and `claude-opus-4-8` executors (the request `model`) use the same list of 13 valid advisors, and both models are on it. Either one can advise itself or the other.

The other eleven are `claude-mythos-5-2`, `claude-fable-5-2`, `claude-mythos-5-1`, `claude-fable-5-1`, `claude-mythos-5`, `claude-fable-5`, `claude-opus-5-6`, `claude-opus-5-5`, `claude-opus-5`, `claude-sonnet-5-6` and `claude-sonnet-5-5`.

For a `claude-opus-4-8` request, this definition is valid:

```json
{"type": "advisor_20260301", "name": "advisor", "model": "claude-opus-4-7"}
```

An advisor outside the 13 returns `400 invalid_request_error`.